# Worked Example: Tracing a Fall in Organic Traffic with Windsor.ai for Organic Traffic

Suppose a site owner notices that organic clicks have fallen and has the Windsor.ai for Organic Traffic plugin installed in Claude. One possible order of work follows.

**Locate the drop.** The owner starts with `/find-traffic-drop`, the command that finds the pages, queries or channel responsible for a decline in organic clicks or sessions.

**Get the wider picture.** Next comes `/seo-report`, an organic search report built from Google Search Console. It shows top queries and pages, movers, branded share, and pages whose impressions are high while their click-through rate (CTR) is low.

**Check indexing.** The owner gives the affected URLs to `/index-check`. That command relies on Search Console URL inspection to check how Google indexes a list of URLs, and it also checks the state of the property's sitemaps.

**Check speed.** Running `/page-speed-check` returns Core Web Vitals and the performance score from PageSpeed Insights for the site's top organic landing pages.

**Ask follow-up questions.** A question about clicks, impressions, CTR or average position in organic Google Search falls to the `google-search-console` skill. A question about sessions, users, new users, engagement or conversions/key events falls to the `google-analytics-4` skill, which analyzes Google Analytics 4 (GA4) website or app data.

**The agent for multi-step work.** Because this investigation crosses several tools, it also suits `organic-traffic-analyst`. That agent is the plugin's organic search and SEO (search engine optimization) analyst for multi-step work across Google Search Console, GA4, Google Business Profile, Bing Webmaster Tools, PageSpeed Insights and the SEO tools.